**Briefing: customer and financial data in a cim-builder CIM**

*Subject.* The cim-builder skill in Anthropic's anthropics/financial-services repository (Investment Banking plugin) drafts a Confidential Information Memorandum (CIM) for a sell-side M&A process. Anonymization appears at several points in its instructions.

*At intake.* Claude asks for customer data, anonymized if needed. The other inputs it asks about are 3-5 years of historical financials, the budget or forecast, a quality of earnings report if available, management presentations, prior presentations or board decks, the org chart, and the company website and marketing materials.

*In Customers & Sales.* Top customer analysis is anonymized if the process is pre-LOI, that is, before the letter of intent. The chapter also gives customer number, segments and geography, concentration and retention metrics, the sales process and go-to-market strategy, and pipeline and backlog.

*In the Financial Overview.* Revenue is analyzed by segment, geography and customer type. Beside it stand a historical income statement for 3-5 years, an EBITDA bridge and margin analysis (EBITDA is earnings before interest, taxes, depreciation and amortization), a balance sheet overview, a cash flow summary, capital expenditure history and working capital analysis. The management forecast or budget appears if it is included.

*In the Appendix.* The customer list is anonymized. Detailed financial statements, a product catalog and management bios accompany it.

*General rule and sign-offs.* Sensitive customer data stays anonymized unless the seller approves otherwise, and the CIM carries a disclaimer page. The skill says to work with legal on that confidentiality disclaimer and any regulatory disclosures, and to obtain management's review for factual accuracy before distribution.